`BetaTunnelCertificate` is the object returned by Create Tunnel Certificate in the Claude API's Tunnels API (research preview). It represents a CA certificate attached to a tunnel. Its fields are `type`, which is always `"tunnel_certificate"`, plus `id`, `archived_at`, `created_at`, `expires_at`, `fingerprint` and `tunnel_id`. A 200 response has this shape, shown with placeholder values:

```json
{
  "id": "id",
  "archived_at": "2019-12-27T18:11:19.117Z",
  "created_at": "2019-12-27T18:11:19.117Z",
  "expires_at": "2019-12-27T18:11:19.117Z",
  "fingerprint": "fingerprint",
  "tunnel_id": "tunnel_id",
  "type": "tunnel_certificate"
}
```